`role_ids` is the field of an `rbac_group` object that lists the roles attached to a Claude Enterprise group, as IDs prefixed `rbac_role_`. The Admin API's `GET /v1/organizations/rbac_groups` returns it with each group's `id`, `name`, `source_type`, `created_at` and `updated_at`. The groups sit in `data`, beside the paging fields `has_more` and `next_page`.

```json
{
  "data": [
    {
      "type": "rbac_group",
      "id": "rbac_group_01UvWxYzAbCdEfGhIjKlMn",
      "name": "Engineering",
      "source_type": "direct",
      "role_ids": ["rbac_role_01CdEfGhIjKlMnOpQrStUv"],
      "created_at": "2026-03-18T10:01:42Z",
      "updated_at": "2026-05-02T08:55:09Z"
    }
  ],
  "has_more": false,
  "next_page": null
}
```